The Sentry plugin is a plugin for Claude Code, listed in the Claude plugin marketplace on claude.com. Its purpose is to help with debugging, and the listing describes it as "Sentry Plugin for Claude Code to help with debugging including MCP and skill capabilities." The install count displayed on that listing was 38,810.